The transparency log is how you verify Access Transparency events on Claude Platform. Those events, of type `anthropic_access`, reach you through the Compliance API Activity Feed and record that someone at Anthropic viewed your data. The Activity Feed delivers the events and the reason codes explain why access happened, while the transparency log serves to verify the events themselves.